**Q: We set up our Enterprise Frontier Safeguards S3 bucket with CloudFormation and have been cleared to cut Anthropic's access. Which stack do I delete, and will it take our bucket down with it?**

Delete the stack that belongs to that bucket. You'll find its name in your deploy command, in one of two forms:

- `anthropic-storage-<RoleDigest>`
- `anthropic-storage-<organization ID>`, for a setup with fixed role names

Your bucket and its key both survive the deletion. For customer-owned storage in Enterprise Frontier Safeguards (EFS, in beta), deleting the stack is how CloudFormation users remove the IAM roles that give Anthropic access. Be sure you're finished first, because deploying the template again doesn't restore that access.